So that a user does not answer the same company questions in every legal plugin, Anthropic's claude-for-legal plugins keep the answers in one place. During corporate-legal setup, the cold-start-interview skill has Claude collect them when no profile exists yet and save them using the template `references/company-profile-template.md`. When a profile is already present, Claude is to present a one-line summary and, if the user confirms it, move straight to plugin-specific questions. The shared file is `~/.claude/plugins/config/claude-for-legal/company-profile.md`.